**Forum answer: "Can I rebuild a Cowork scheduled task's run history from session metadata?"**

*The question.* A developer at a Claude Enterprise organization wants a table of task name, run time and session for Cowork scheduled tasks that run in the cloud, built from the Compliance API's `GET /v1/compliance/apps/sessions/remote`.

*The answer.* The list supports only part of that table.

The task name is unavailable, because no session field carries a task's name or its schedule. The one link is `scheduled_task_id`, a value prefixed `trig_` (for example, `trig_01HnRsTuVwXyZaBcDeFgHjK7`) that identifies the task whose run started the session. That task might no longer exist. The field is `null` when no task is recorded, and this can happen even though a task started the session or ran in it.

The run time is unreliable. A run either starts a new session or continues an existing one. In the second case, `created_at` still shows when the session began, and `scheduled_task_id` keeps whatever value it had before. A column labeled "run time" and filled from `created_at` would be wrong for those runs.

The query cannot select by task, since the endpoint has no `scheduled_task_id` filter. Ownership offers a way to narrow the search. Each cloud run takes place in a session owned by whoever owns the task. For a task that a user created in Cowork, the session shows that user in `user`, with `agent_id` and `started_by_user` set to `null`, and passing the user's ID in `user_ids[]` matches it. After fetching, compare `scheduled_task_id` in your own code.

A table that the data does support has the columns session ID, owner, session creation time and recorded starting task.